Grace coordinates volunteers for a community festival and keeps everything in spreadsheets. She would like to try Claude there, but she does not want to design a workbook from a blank page just to learn the basics.

Claude for Sheets had a ready starting point for people in her position. According to the evaluation set of the Claude Cookbook guide "Retrieval augmented generation" (July 2, 2024, written for Claude 3-era models), a user could get started by making a copy of Anthropic's pre-made Claude for Sheets workbook template. Copying the template was the essential step in the reference answer. In the guide's recorded run, an answer from Claude 3 Haiku also described installation and API key setup, and the judge, Claude 3.5 Sonnet, accepted those details as extra context. Following that July 2024 description, Grace would copy Anthropic's template and work in her copy.